So that a new intake does not overwrite earlier work, Claude checks the working folder for its three output names before writing. A clash on even one of them changes all three: each gets the first number free across the set, placed before `.md`, giving `prospect-summary-2.md`, `analyst-handoff-2.md` and `what-to-expect-2.md`, then `-3`. Later steps keep the names as written, so a compliance redraft becomes `prospect-summary-2-compliance-redraft.md`. This naming rule belongs to prospect-intake, a skill in Anthropic's Claude for Financial Advisors plugin.